An event planner who codes on the side has a Python script that asks Claude Opus 5.6 for wedding seating charts. The console sits silent during the reasoning, and she would like it to report what is being worked on.

Thinking titles, a beta Messages API feature, stream short status lines while Claude thinks. With Anthropic's Python SDK, the script opens a stream, passes the beta, and sets `display` to `"titles"`:

```python
client = anthropic.Anthropic()

with client.beta.messages.stream(
    model="claude-opus-5-6",
    max_tokens=16000,
    betas=["thinking-display-titles-2026-12-01"],
    thinking={"type": "adaptive", "display": "titles"},
    messages=[
        {
            "role": "user",
            "content": "Plan seating for 90 wedding guests at tables of 10.",
        }
    ],
) as stream:
    for event in stream:
        match event.type:
            case "thinking":
                print(event.thinking, end="", flush=True)
            case "text":
                print(event.text, end="", flush=True)
```

Events of type `"thinking"` carry the titles in `event.thinking`, and events of type `"text"` carry the answer in `event.text`. Each title ends in a newline, so the titles print on separate lines.